At a software company on Claude Enterprise, a data analyst named Lena wants Claude to work with an internal reporting server. She cannot tell whether she has to install something on her laptop or whether someone else sets it up.

With MCP tunnels, the setup belongs to the infrastructure team. Anthropic's Claude changelog describes the split this way: the organization's infrastructure team runs the tunnel software inside its network, and members then use those private MCP servers as custom connectors. The tunnel is what connects Claude to MCP servers behind the firewall, without opening inbound ports.

So Lena asks her infrastructure team to run the tunnel, and once it is running she uses the reporting server as a custom connector in Claude. Her organization first needs access, which it gets by contacting its Anthropic account team. HIPAA-ready organizations cannot use tunnels.